An attempt by Claude to reach something beyond the user's limits triggers an immediate notification, and the user then decides whether to permit it. Inside those limits, Claude executes commands with fewer permission prompts. Anthropic achieved this by applying its sandbox runtime, a tool that restricts which directories and network hosts an agent may use, to shell commands in Claude Code. The resulting feature, introduced on October 8, 2025, is the sandboxed bash tool.